Claude's Messages API qualifies for zero data retention, abbreviated ZDR, with one caveat attached to its status. The status is "Eligible", and the caveat is that restrictions apply to Covered Models, a named group of models. What the eligibility covers is described as standard API calls for generating Claude responses, made through the `/v1/messages` endpoint.